A chess-training site counts edits to each player's opening-repertoire note, and the count keeps exceeding the number of text changes its server made. The note is a memory in a Claude Managed Agents memory store (public beta, header `agent-memory-2026-07-22`), and the site counts memory versions, the immutable snapshots recorded per mutation, whose `operation` is `"modified"`.

That value covers more than host-side text edits. A version is marked `"modified"` when `memories.update` changes `content`, changes `path` (a rename), or changes both. It is also marked `"modified"` when the agent writes to the store's mounted directory during a session. This Python rename, with no new text, adds one:

```python
client.beta.memory_stores.memories.update(
    mem.id,
    memory_store_id=store.id,
    path="/archive/sicilian_repertoire.md",
)
```

Renames and the agent's own file writes can explain the extra entries.